"If the Zoom library draws the faces, how do they end up inside my window?" asks a junior desktop developer who has inherited a Win32 app for a sales team.

The partner-built Zoom plugin in the anthropics/knowledge-work-plugins repository answers this in its Meeting SDK (Windows) skill, under the SDK-rendered approach built on `ICustomizedVideoContainer`. The app supplies its own Win32 window. The SDK creates a child HWND, meaning a child window, inside it and renders video into that child through D3D11 (Direct3D 11). The app then positions each video element by passing a rectangle:

```
IVideoRenderElement::SetPos(RECT)
```

The skill sums up the division this way: "You control layout, the SDK controls pixels." The developer therefore writes placement logic and no drawing code for the video. The approach requires Custom UI mode, enabled with `ENABLE_CUSTOMIZED_UI_FLAG`.